Mei is chasing an authentication failure in a CI job. Two quick ideas occur to her: dump everything the job's environment holds into the log to see what is set, and grant the workflow broad access to rule out a rights problem.

Both go against the `CLAUDE.md` of the GitHub repository anthropics/claude-agent-sdk-typescript, which guides Claude Code and other coding agents working there. The file closes with this instruction: "Keep each workflow's `permissions:` block minimal, and never print tokens or environment variables in workflow logs." The first part concerns the `permissions:` block in every GitHub Actions workflow in the repository. The second covers environment variables as well as tokens, and it carries no exception for debugging. If Mei hands the task to a coding agent, the agent is under both rules.